A developer building a coding agent lets users type while tests run. The app forwards those words as a `role: "system"` entry directly after the test output, and on Claude Sonnet 5.5 the agent sometimes carries on as though nothing had been typed.

The cause is a safety behavior. Claude Sonnet 5.5 and Claude Haiku 5.5 are trained to resist prompt injection arriving through tool results. A mid-conversation system message (a system-role message appended inside `messages` in the Messages API) that lands right after a tool result can look like untrusted text to these two models, so they might ignore it.

On Claude Sonnet 5.5 and Claude Haiku 5.5, the user's words belong in a `text` block after the last `tool_result`, inside the same `user` message.